**Decision guide: choosing the next step for an MCP tool's error message**

Anthropic's guide to writing tools recommends error messages that hand Claude a specific next step. When you are writing an error for a tool on an MCP server and can't decide what that step is, ask one question: who can fix this? Three answers are common. The examples come from a server that books meeting rooms for staff members, with the tools `book_room` and `find_available_rooms`.

**Is the fix within Claude's reach?** Then explain how to correct the call. A staff member wants a room at 2 p.m., and Claude gives `book_room` the hour 2 when the tool expects 14.

> Rooms can't be booked at 2 a.m. Use a 24-hour clock, such as 14 for 2 p.m.

**Does the person using Claude have to decide?** Then direct Claude to ask that person. The requested day is a holiday and the office is closed. Only the staff member knows which other day would work.

> The office is closed on January 1. Ask the staff member to choose another day.

**Is the problem beyond both of them?** Then give Claude something to pass on to the person. The booking API is down, so `find_available_rooms` fails whatever Claude changes.

> The booking API isn't responding. Tell the staff member to try again later.

| Who can fix it | What the message tells Claude to do |
|---|---|
| Claude | Correct the call |
| The person using Claude | Ask that person to choose |
| Neither | Relay the situation to the person |